**I live in tmux copy mode and `Cmd+f`. Which Claude Code renderer plays nicely with those?**

Choose the classic renderer. It leaves the conversation in your terminal's native scrollback, so `Cmd+f` and tmux copy mode behave as they normally do. Fullscreen rendering, the research preview alternative, draws on the alternate screen buffer, where your terminal's `Cmd+f` and tmux search don't see the conversation.

To switch, run `/tui default` in Claude Code, or set `CLAUDE_CODE_DISABLE_ALTERNATE_SCREEN=1` to force the classic renderer over the saved `tui` setting. Neither works for background sessions opened from agent view or `claude attach`, which always render fullscreen.